**Q: I wrote a custom plugin and it's sitting in a folder on my machine. How do I get my TypeScript Agent SDK agent to load it?**

Use the `plugins` option in the `Options` object that you pass to `query()`. It loads custom plugins from local paths, which fits a plugin stored in a folder on your machine. The value is an array of `SdkPluginConfig` objects, so a single call can list more than one entry. The default is `[]`, meaning this option loads nothing until you fill it in.

Take care to choose the right field. `mcpServers` holds MCP server configurations, `agents` defines subagents programmatically, and `hooks` registers hook callbacks for events. A custom plugin on a local path belongs in `plugins`.